**Q: Ultrawide monitor, full-width terminal, and Claude's paragraphs run edge to edge. Can I narrow them without squashing tables?**

Use the `maxProseWidth` setting. Claude Code 2.1.282 (September 24, 2026) added it to cap the width of Claude's prose in wide terminals. The cap applies to prose only: tables and code blocks keep the full width of the terminal. Your paragraphs wrap at a shorter line length, while a wide table or a long line of code still has the whole window to use. The setting needs Claude Code 2.1.282 or later, which `claude --version` will confirm.